**Q: How do I check how much of the Claude Security promo credit we have left?**

Organization admins can find the promotional balance in two places. One is **Organization Settings > Usage**, under **Services**. The other is **Organization Settings > Claude Security**, under **Spend limit**. If you aren't an admin, ask one to look it up for you.

The balance belongs to the Claude Security launch offer for Claude Enterprise organizations, which grants up to $25,000 in credits in each of two consecutive months and ends December 31, 2026. Claude Security is in beta on Enterprise plans. Unused credits don't carry into the next month, so check the balance before your current month closes.